**Q: Someone told me the doubters at Thomson Reuters changed their minds about Cowork within hours, mostly over plain office files. Is there anything to that?**

There is, on the account of Thomson Reuters CTO Joel Hron. Asked by Anthropic what had surprised him, he pointed to how strong Cowork, Anthropic's agentic product for non-technical knowledge work, is with everyday enterprise files, especially spreadsheets and presentations. He called its ability to analyze, transform and generate outputs in those formats "extremely impressive, even early on." Some people were skeptical at first, he said, and came back a couple of hours later saying, "I'm converted." Hron added that in an enterprise environment such credibility "is earned through real workflows, not demos."